**Following background work that a Managed Agents agent starts**

In the beta Claude Managed Agents API, a session's agent can write a program, called a plan, and start it as background work. This unit of work is a workflow run. A client that wants to group a run's events can key on `workflow_run_id`, since all of the run's `workflow_run.*` events share that value. The first place to pick up the identifier is the one event that opens each run's sequence, `workflow_run.created`.